Marcus maintains a customer dashboard and wants a simple on/off badge showing whether a customer has brought their own encryption key for Claude on Google Cloud's Agent Platform.

The `cmek` field of the Claude API's Google-managed data controls gives him that. CMEK stands for customer-managed encryption key: the key in the end customer's Google Cloud KMS that is set for each region. The field takes one of two shapes, told apart by `type`. With `"disabled"`, the control is off and has no keys. With `"enabled"`, it is on and has a key for at least one region.

An enabled control doesn't imply a key everywhere, so Marcus labels the badge "on for at least one region". He reads `cmek.type` from `GET /v1/user_profiles/{user_profile_id}/providers/google/data_controls`, which is in beta and needs `google-managed-data-controls-2026-09-01` in the `anthropic-beta` header.